Retry, fall back to files, or stop: those are the options a business owner is given if a connected tool breaks partway through a prospecting run. Before asking, Claude names the connector that failed, whether that is Apollo, HubSpot or the mail connector. This handling of failures is listed among the gates that must hold in the grow-pipeline skill of Anthropic's small-business plugin.